An organization on claude.ai can mark a plugin synced to Claude Code as required, and Claude Code then won't let you switch it off. Whether you use the `/plugin` **Installed** tab or `claude plugin disable`, no change is saved and the plugin keeps running as enabled. A plugin that a required one depends on gets the same refusal, with wording that identifies the required plugin. For the required plugin itself, the refusal reads:

```text
Plugin "<name>@synced" is required by your organization and can't be disabled here. Contact your admin to change it.
```